**Where `"admin_api"`, `"console"` and `"unspecified"` appear on spend limit updates**

The strings `"admin_api"`, `"console"` and `"unspecified"` are the three values a parser can meet in one field of a workspace spend limit update in Anthropic's Compliance API. A complete parser also handles null and an absent field, because both are allowed. The activity type is `workspace_spend_limit_updated`, listed through `GET /v1/compliance/activities` for changes to a workspace-level API spend limit's amount, and the field carrying these values is `request_source`.